**Q: What's BitsEvolve at Datadog, and what held it back?**

BitsEvolve is a closed-loop evolutionary optimization harness that Datadog built in September 2025. A council of models generates code variants, and a cascade of benchmarks, tests and production observability decides which ones survive. Sesh Nalla, Datadog's VP of engineering, called it his first glimpse "that parts of software could be cultivated like living organisms — grown through variation with feedback, and adaptation."

Its bottleneck was the feedback loop itself. As the July 2026 claude.com article on Datadog put it, evolution is only as good as the environment it adapts within.